**Q: Cheat sheet, please: what comes in and what do I send back for `navigate`, `type` and `screenshot` in Claude's browser toolset?**

For `browser_toolset_20260801` on the Claude API, `navigate` supplies `url` and `type` supplies `text`, and you answer both with text. A real executor (your browser-driving code) also adds a `browser_state` block, which reports tabs, to navigation and tab-management results:

```json
{
  "type": "browser_state",
  "tabs": [
    {
      "tab_id": "tab-1",
      "title": "Documentation",
      "url": "https://example.com/docs",
      "active": true
    }
  ]
}
```

`screenshot` is answered with a content list holding an image block of the captured viewport. In Python, with `png_base64` as your base64-encoded PNG:

```python
[{"type": "image",
  "source": {"type": "base64", "media_type": "image/png", "data": png_base64}}]
```